Dmitri is building a desktop note-taking app that connects to restricted Model Context Protocol (MCP) servers over HTTP. When the browser returns from sign-in, he wants to confirm which authorization server answered. His draft copies the expected server name from a settings field that anyone can edit.

The MCP authorization specification (version 2026-07-28) tells his client where that value comes from and when to save it. Before redirecting the user-agent (the browser), the client MUST record the `issuer` value from the selected authorization server's validated metadata document. It associates that value with the same per-request record that holds the PKCE code verifier, and the `state` value if one is used.

The client later checks the response's `iss` parameter against the recorded issuer. That check provides no protection if the expected issuer came from an unvalidated place, so Dmitri reads it from the validated metadata instead.